**Source attribution tags in vendor-agreement-review**

The source-attribution rule in the `vendor-agreement-review` skill of Anthropic's claude-for-legal repository has Claude tag every statute, regulation or case cited in the memo by where it came from:

- `[Westlaw]`, `[statute / regulator site]`, or the MCP tool name: retrieved from a legal research connector
- `[web search — verify]`: found by web search
- `[model knowledge — verify]`: recalled from training data
- `[user provided]`: taken from the counterparty draft or house files

Citations tagged `verify` carry higher fabrication risk and should be checked first. The tags are never to be stripped or collapsed.